**Noticing every model fallback with the TypeScript Claude Agent SDK**

Five triggers can cause a model fallback that the Claude Agent SDK for TypeScript reports: `model_not_found`, `permission_denied`, `overloaded`, `server_error` and `last_resort`. Consumers were already notified of the first two, and release 0.3.174 extended notification to the other three. It also added `server_error` and `last_resort` as values of the `trigger` field. The message that carries this field is `system/model_fallback`.